# Why ordinary tool calling gets expensive on large results

In traditional tool calling with the Claude API, the model asks for a tool, the application runs it, and the result goes back into Claude's context window. That pattern has two costs, and the Claude Cookbook tutorial on Programmatic Tool Calling (PTC), published November 24, 2025, measured them on a mock team expense API with `claude-sonnet-4-6`.

The task was to find the engineers who had overspent a $5,000 quarterly travel budget. Using traditional tool calling, the agent identified the three people over the limit: Alice Chen, Carol White and Grace Taylor. Getting there took 4 API calls, 110,473 total tokens and 35.38 seconds.

The first cost is context. Each employee could have 100 or more expense line items, and every record carried metadata such as receipt URLs, approval chains and merchant information. All of it had to pass through the model so that it could parse the records, add up totals by category and compare them with budget limits.

Latency is the second cost. The steps depend on one another: team members are fetched first, then each person's expenses, then custom budgets for those above the standard limit. Every step is a sequential round trip through the model, and every round trip adds waiting time.

PTC addresses both by letting Claude write code that calls the tools and processes the large datasets inside the code execution environment. The application still runs each tool and still returns the result through the Claude API. What changes is the reader of that result. Output from a `direct` invocation, meaning one that the model made itself, is seen by the model. Output from a call made by `code_execution_20250825` is seen only by the code execution container, so the raw records stay out of the context window.